"Who's on call for payments this week, and what's the escalation path if they don't respond?" is a sample prompt for checking on-call and escalations. "Draft a runbook for database failover based on how we handled the last two incidents." shows authoring response documentation. Two further prompts cover responding to an incident (opening it, paging the on-call, starting a timeline) and investigating what happened (the impact window, what was changed, what is still open). These four uses come from the Claude marketplace listing for the incident.io plugin.